The history-editing check for preserved thinking fails when the system prompt, the tool list or an earlier message has changed since a thinking block was produced, and it covers Claude Sonnet 5.5 thinking blocks. With `thinking.block_binding.prefix_mismatch_behavior` unset, a Claude Sonnet 5.5 request that fails the check might get the 400 or might not. The `block_binding` field, which needs beta `thinking-binding-controls-2026-08-01`, is accepted by Claude Sonnet 5.5 only while thinking is on.